**Worked example: four Claude users on the day Haiku 4.5 left the model selector**

On Oct 29, 2026, Anthropic announced in the Claude changelog that Claude Haiku 4.5 was leaving the model selector, the menu for picking a model, for Free, Pro, and Max users, with Claude Haiku 5.5 as its replacement. The four hypothetical people below show how the announcement applied in different situations.

**Dana has a Pro plan, with Haiku 4.5 as her selected model in chat.** She fell within the change. Anthropic said that users who had Haiku 4.5 selected were switched to Haiku 5.5, so that became her model. According to the company, nothing was deleted in the switch.

**Ravi uses Claude on an Enterprise plan.** His plan was outside the removal. Anthropic stated that Haiku 4.5 was still available on Enterprise plans, and it said the same of Team plans.

**Mei uses Haiku 4.5 in Claude Code.** Anthropic named Claude Code among the places where Haiku 4.5 remained available, so she could go on using it there.

**Tom calls Haiku 4.5 through the Claude Platform API.** The API was also on Anthropic's list of places that kept the model on that date.

Of the four, only Dana was moved to Haiku 5.5. Her case combined a place covered by the removal (chat), an individual plan (Free, Pro, or Max), and Haiku 4.5 as the selected model.